**A person has to OK refunds before Claude's tool issues them. Manual loop or tool runner in Go?**

Your starting point decides. With Anthropic's Go SDK for the Claude API, a tool call that needs a person's approval first is one of the reasons to write a manual loop, in which your code executes the tools and sends `tool_result` blocks back.

Code that already uses the beta tool runner has another option: gate the approval in the tool's handler, the function you pass to `toolrunner.NewBetaToolFromJSONSchema`. For your refund tool, the handler asks for the person's decision before it does the refund, and the runner keeps driving the conversation. An existing runner integration therefore doesn't need a rewrite to add approvals.